Claude Managed Agents sessions are, in some cases, reported under a service account that Anthropic manages. Its ID has the form `svac_...`, and it appears in the usage report (`/v1/organizations/usage_report/messages`) of the legacy Usage and Cost API for Claude Console organizations. The account is not listed alongside the service accounts that the organization creates. This attribution applies to some sessions only, not to all Managed Agents usage.